**Taking over a Claude API service and the previous owner said "caching is handled." How would you verify that?**

Use two checks, one in the code and one in the numbers. In the request-building code, search for `cache_control`. Those breakpoints are what you look for to see whether prompt caching has been set up on the requests.

Then see what happens in practice by reading two usage fields, `cache_read_input_tokens` and `cache_creation_input_tokens`. Comparing `cache_read_input_tokens` with uncached input gives the real cache hit rate. If the service already logs `response.usage` for each request, a representative day of logs answers this at no API cost. If it doesn't log usage yet, add that logging and work from the code estimate in the meantime.